**The button that isn't there**

Grace, a project manager on a Team plan, loves a planning setup that a coworker shared with her in Claude and wants to make it available company-wide. She opens it in Customize > Plugins and finds no "Publish to org" button.

That button submits a Claude plugin (a package of skills, connectors and sub-agents) to the organization's library on Team and Enterprise plans. It can be missing for two reasons: the organization has publishing turned off, or the plugin isn't one the user created. Plugins that were shared with you, installed from a marketplace or installed from the organization's library can't be published.

Grace's case is the second one, because the plugin was shared with her. If the button were missing on a plugin of her own, she should check with her organization owner.